**When "please remember to" isn't enough**

Priya maintains a billing service, and she opens every Claude Code session with the same reminder about a cleanup step that should follow each change. She is uneasy that the step still rests on the model deciding to perform it, because she wants it done every single time.

Claude Code hooks are the feature for this. A hook is a shell command that the user defines, and Claude Code itself runs that command at a specific point in its lifecycle, such as after a file edit. The control is deterministic: the action always happens, with no dependence on the LLM choosing to run it. Priya moves her cleanup command out of her opening message and into a `hooks` block in a Claude Code settings file, attached to the lifecycle event where it belongs.